**Default values of `view` for memory operations (Amazon Bedrock)**

The `view` query parameter in the beta memory endpoints of the Claude API on Amazon Bedrock controls whether a returned `memory` or `memory_version` includes its `content`. Its default depends on the operation. Retrieve operations default to `full`. List, create, and update operations default to `basic`, under which `content` is `null`. As a result, calling Retrieve a Memory with no `view` value returns the text of the memory, a document stored at a path in a memory store.